**Streaming and raw bytes after moving to `anthropic` 1.x**

Sending raw bytes through the `anthropic` Python SDK 1.x uses the `content=` argument, so 0.x code that put a `bytes` value in `body=` has to change. Type tests deserve a search as well: an `isinstance` call that checks against `Stream` cannot stay as written and needs a new target. Finally, 0.x code that asked for streaming by giving `parse` a `stream=` argument must switch methods, and the 1.x method for it is `messages.stream()`.

```text
0.x: body=payload       (payload is bytes)
1.x: content=payload
```